**plan-zoom-product: usage line and frontmatter**

The `plan-zoom-product` skill, part of the partner-built Zoom plugin for Claude, helps choose a Zoom surface for a use case. Its `SKILL.md` file documents usage this way:

```text
/plan-zoom-product $ARGUMENTS
```

The frontmatter, the metadata block at the top of the file, gives a hint for the argument and also marks the skill as not user-invocable:

```yaml
argument-hint: "<product idea, app type, or integration goal>"
user-invocable: false
```

Both the slash-style usage line and the `false` setting appear in the same file.